# Precision, recall and what a reviewing model chooses to report

Two measures describe an automated code reviewer. Precision is the share of its reported findings that are real bugs. Recall is the share of real bugs that appear in its report. Both are computed from what the model writes down, so a bug that the model noticed but left out lowers recall exactly as a bug it never saw would.

That gap between noticing and reporting matters on Claude Sonnet 5. Review prompts often carry a restraining phrase such as "don't nitpick," "be conservative," or "only report high-severity issues." Claude Sonnet 5 might obey such a phrase more faithfully than earlier models did. It can examine the code to the same depth, identify the defects, and then withhold whatever it judges to fall under the stated bar. Lower-severity bugs are especially affected.

A harness (the prompts and code that surround the model) that was tuned for an earlier model might therefore score lower recall at first on Claude Sonnet 5. Precision typically goes up, and measured recall can go down even though the underlying ability to find bugs has improved. The likely cause is the harness, not a regression in capability.

When Claude Sonnet 5 is meant to filter its own findings in a single pass, the threshold should be concrete. A qualitative term such as "important" does not say where the line is, while this wording does:

```text
report any bugs that could cause incorrect behavior, a test failure, or a misleading result; only omit nits like pure style or naming preferences.
```

Whether a rewrite helped is a question for measurement. Iterate on the prompt against a subset of your evals or test cases, and check for gains in recall or in F1 score, which combines precision and recall in one number.